Taskaid is a personal workspace for task management and day planning, listed in the Claude marketplace as a connector that a user can add to Claude. Every assistant that the user connects to Taskaid shares the same workspace. Because of that sharing, work begun in one chat, or in a different assistant, carries on from the point where it stopped. The marketplace listing describes it as a workspace "between you and your agents, so work continues across conversations and assistants."